**From pictures and prose to a working page**

Claude can produce a working web interface from two kinds of input: a written description and uploaded images. This rests on a pair of abilities used together. Vision lets Claude look at a screenshot and take in its style, and coding lets it turn that understanding into a page that runs. A personal portfolio site is a natural case, because it has to express two things at once: the story of a career and the visual taste of the person behind it.

Each of those comes from its own set of uploads. The career story comes from documents. A resume in PDF form gives the background, a PDF of project descriptions supplies 3-5 detailed examples of the person's best work, and any other achievements worth highlighting can be added alongside them. These files let Claude build a site that represents the person's actual work.

Taste is conveyed by example. Screenshots of portfolios the person admires, uploaded as PNG files, show Claude the intended aesthetic direction. UI code snippets copied from designs the person likes serve the same purpose, so the reference material can be either an image or a piece of code.

None of this requires the person to program. Someone who has never written a line of code can have Claude build the portfolio and then learn from Claude how to put it live on the internet. Claude Academy files the exercise, titled "Create a custom webpage," as a personal task that takes about 15 minutes.